A Claude Code user who adds Ory's plugin from the Claude plugin marketplace gets one MCP server, and that server runs locally on the user's computer. Its name is Ory Claude MCP. It belongs to the Ory Agent Plugin, whose stated scope covers scaffolding skills, a local Ory instance, and authentication, authorization, and audit applied to each tool call.